**Q: Our self-hosted Claude Code runner works fine, but every session needs a bit of prep before Claude starts. What's the right tool for that?**

A wrapper script. In Claude Code self-hosted environments (public beta, Team and Enterprise plans), a wrapper is an executable on the runner host that the runner starts in place of the Claude Code binary. It's meant for setup that each session needs and the runner can't do on its own:

- Provisioning short-lived credentials scoped to the session creator
- Exporting environment-specific secrets
- Preparing language toolchains
- Applying resource limits around the child process

If your prep falls into one of those categories, put it in the wrapper, then have the wrapper hand control to Claude Code with `exec "$CLAUDE_RUNNER_CLAUDE_BIN" "$@"`.